Users who upgrade from an older package of a Zoom Meeting SDK Windows app need a cleanup step so that the share function works normally in the new version. The partner-built Zoom plugin's deployment guide (Anthropic's knowledge-work-plugins repository) sets two conditions for it: the step happens before the new version is installed, and it runs with administrator privileges. The command that performs it is:

```cmd
cptinstall.exe -uninstall
```